A business reporter is drafting a story on people who make software without programming experience. Her editor asks for one hard number showing how much gets built this way, with the time window attached.

Anthropic's case study on Anything supplies one. Anything is a software startup whose AI agent, powered by Claude and the Claude Agent SDK, builds products for non-technical people. According to the case study, Anything's users built more than 800,000 apps in the five months before it was written, and many of those users had never written code.

To quote the figure accurately, the reporter should keep three details together: the count is "800,000+" apps, it covers a five-month period rather than the company's whole history, and it comes from Anthropic's account of its customer.